Support tickets pile up at a cover-letter drafting site: every generation fails with HTTP 429. The on-call developer slows traffic to a crawl and waits an hour, but the failures continue.

On Claude Platform on AWS, a 429 can come from the monthly spend cap, and pausing doesn't clear that kind. The Start, Build, and Scale usage tiers each carry such a cap. Once the organization's usage for the calendar month reaches its tier's cap, API requests fail with HTTP 429. Retrying doesn't succeed until one of two things happens: the clock reaches 00:00 UTC on the first day of the next month, or the organization moves to a higher tier. To restore the site before the month ends, the developer's option is to request a higher tier.